"Allow anyway" is the override for a skill or plugin that skill and plugin scanning, Claude's malicious-content check on Enterprise plans, has blocked or warned about. It is open to Owners, Primary Owners, and people whose role has the **Libraries** permission set to "Can manage." An uploader without that permission can't override a block on their own skill. The option, where shown, is in Organization settings > Plugins & skills or the Customize tab. Selecting "Revoke" undoes it later.